**Settling the tool list before an async conversation begins**

Once a conversation is stored server-side as a message thread (a Claude Messages API beta, header `message-threads-2026-08-12`), follow-up requests have no room for tool definitions. Those continue requests contain only new messages, and a `tools` field on one is rejected with a 400, whatever its value. An agent that plans to run async tools on the thread therefore has to settle its tool list on turn one, and the list needs to include the async tools feature's wait tool. Turn one is the request with `"thread": {"type": "create"}`, known as the create request.